**So I'm building a RAG setup for Claude, and my vector database docs keep saying "cosine distance." I figured it was another name for cosine similarity, but my best matches have tiny numbers. What's going on?**

They are related but run in opposite directions. Cosine distance, a term you will often see in vector database documentation, is defined as:

```
cosine distance = 1 - cosine similarity
```

Cosine similarity measures the cosine of the angle between two embedding vectors, and values near 1 mean very similar. With cosine distance, values close to 0 mean high similarity, and larger values mean less similarity. Small numbers on your best matches are therefore expected. A chunk with a cosine similarity of 0.983 to the query has a cosine distance of 0.017, while a chunk at 0.398 has a distance of 0.602.